**Can I code my client as "send a message, then block until the next `agent.message`"?**

That can hang. With async tools in Claude Managed Agents, the agent keeps working while calls run, and the timing of its reply isn't fixed. It might answer before the open calls end or after them, it might wait until one of its scripts gives output, or the reply might never arrive as an `agent.message`.

The last case has a specific cause: text in a response that also starts a script, or waits for one, might have no `agent.message` event. Keep handling all the stream's events instead of waiting for that one type. When you want a status update while scripts are open, send a message that asks for a report. This makes one more likely but doesn't guarantee it.